**No 400s on my end, just `thinking_mismatch_allowed` entries. "Allowed" sounds harmless, so can I ignore them?**

You shouldn't, because the reason on that entry, `prefix_binding_mismatch`, is yours to fix. It means the content before a thinking block isn't what the block recorded. The Claude API reports it in `input_transformations` when you send the `thinking-binding-controls-2026-08-01` beta header, and the entry's `type` tells you what happened next:

- `thinking_dropped`: the API dropped the block.
- `thinking_mismatch_allowed`: Claude read the block unchanged, and you are billed for it.

The second type shows up only on some models, and only when `thinking.block_binding.prefix_mismatch_behavior` is unset. With either type, find what your code changed before that block and remove the change.